**My SDK doesn't know about `status` on tool results**

*I'm new to async tools on the Messages API. My editor can't find a type for `status` on a `tool_result` block or for the wait tool. Am I using the wrong names?*

If your names match these, they are right:

```json
{ "type": "wait_20261101", "name": "wait" }
```

```json
{ "type": "tool_result", "tool_use_id": "toolu_01", "content": "Started job 12. The tests are still running.", "status": "running" }
```

Check which version of the Anthropic SDK is installed. The latest version has the types for both `status` and the wait tool, and an older installation may lack them. A coding assistant working in someone else's project should ask the user before upgrading the SDK.